Longer synchronous requests carry a risk of a `504` error at the frontend, and a single long request also delays any text until it finishes. Splitting browser microphone audio into short uploads makes the `504` less likely and lets the transcript update incrementally. Those two benefits are the rationale that the partner-built Zoom plugin's Scribe skill, in anthropics/knowledge-work-plugins, offers for pseudo-streaming to Zoom Scribe, though it says the pattern is not the preferred production design for live audio capture.